**Q: If I reuse one JSON schema all week with Claude's structured outputs, when does the cached copy expire? And do my prompts sit in that cache too?**

The clock runs from the most recent use. Structured outputs, the Claude Platform feature that makes Claude's response follow a JSON schema sent with the request, cache that schema for up to 24 hours since it was last used. The window is counted from the latest request that used the schema, not the first.

Your prompts are not part of it. The schema is the only thing cached, and neither the prompts nor Claude's outputs are stored. The feature's eligibility for zero data retention (ZDR) is listed as "qualified", and these are its terms. One further condition comes with them: restrictions apply to Covered Models.